**Am I right that the InfoTrack plugin for Claude searches official registries in real time?**

Yes. The InfoTrack plugin for Claude performs real-time searches, and the places it searches are official government registries and regulated registries. Four kinds of search are named on its Claude marketplace listing: company records, property titles, bankruptcy checks and security interests. The listing closes that series with "and more", so those four are examples and do not mark the full extent of what InfoTrack can search. The plugin's scope is Australian legal, property and compliance searches.